**Retool plugin in the Claude marketplace**

Retool is one of the plugins listed in the Claude marketplace, and its page is at claude.com/marketplace/plugins/retool. The listing carries the tagline "Build production apps and manage Retool with AI agents." That sentence names two kinds of work done through AI agents: building production apps, and managing Retool itself. The page also has an "Add to Claude" link and a list of the tools that the plugin provides.